Picking Claude for Intune from the list of public apps in an Intune app-protection policy will become possible after Microsoft adds it to the protected apps list. Claude for Intune is Anthropic's managed iPhone and iPad app for Enterprise organizations that run Microsoft Intune, and it is not on that list yet. Until the listing happens, admins enter `com.anthropic.claudeforintune` as a bundle ID through the option that the public list will replace, "Select custom apps."